Disagreeing with the outcome of a copyright report does not leave the filer without information on next steps. Someone who reported a Claude user's alleged infringement to Anthropic and is unhappy with the result can learn which review options are open to them by rereading what Anthropic sent. The explanation is in the decision notice they received for that report.